**Q: Which other workflows can `latency-optimize` pass a job to? Short list, please.**

Four workflows in the claude-api skill are its handover targets:

- `build-eval`
- `prompt-audit`
- `hillclimb`
- `preserved-thinking-migration`

`latency-optimize` is the workflow that shortens the wait per completed task, and you start it with `/claude-api latency-optimize`. Its guide sets out when to hand work to each of the four. `cost-optimize` has a different relationship: it is the sibling workflow for spend.

Saying yes to one of these workflows starts it and authorizes nothing more. Its sign-offs and any billed runs still need your separate approval, and a budget you named covers the runs inside that budget only.